**Where partial findings should go**

Your crawler has fetched a few pages and will keep going for minutes. Pasting those pages into the immediate reply to Claude's call is a mistake on two counts: the text comes from outside your control, and outcome-like content may cause Claude to treat the work as complete. Deliver it later, in late results for that call. For async tools on the Claude API, the immediate reply should be short and state that work continues. That reply, marked `"status": "running"`, is the first running result.